Consilio, Everlaw and Relativity are Claude's e-discovery and review MCP connectors. Consilio makes a client's own live matters and Consilio's Aurora Legal AI available to Claude, with every response scoped to what the user is already entitled to see. Everlaw lets Claude search, organize and retrieve documents from Everlaw projects using metadata, keywords and document types, with direct review links. Relativity lets Claude stand up matters, shape workspace schema, govern access and analyze usage in RelativityOne, its AI platform for legal data intelligence.